Clearing every saved monthly recap from a Claude account takes one permanent action that covers all periods and all devices for the account in use. Open the recap on the Reflect page, where Claude summarizes your usage on Free, Pro, Max and Ultra plans, and go to the very bottom. The final item there is "Delete stored reflections"; choose it and confirm with "Delete." There is no way to reverse the deletion, and a recap may still be kept in storage longer in some cases.